**Removing or validating an organization's external key in TypeScript**

Removing an external key from an organization is a DELETE on /v1/organizations/external_keys/{external_key_id}, answered with an `ExternalKeyDeleteResponse`. Validating one is a POST to /v1/organizations/external_keys/{external_key_id}/validate, answered with an `ExternalKeyValidateResponse`. Only the key's ID is passed in either case. The Anthropic TypeScript SDK calls these beta methods `delete` and `validate`, under `client.beta.organization.externalKeys`.

```ts
// DELETE /v1/organizations/external_keys/{external_key_id}
client.beta.organization.externalKeys.delete(externalKeyID)
// POST /v1/organizations/external_keys/{external_key_id}/validate
client.beta.organization.externalKeys.validate(externalKeyID)
```